Six tools for specific legal tasks open Anthropic's changelog description of a gallery for legal work. They are Tabular review, Regulatory horizon scan, Playbook deviation board, Matter board, Jurisdiction survey matrix, and Cite check. Each is an artifact, the term for an interactive tool in Claude such as a tracker or a dashboard, and all six belong to the gallery of artifacts in Claude for Legal.